`macos/com.anthropic.claudecode.mobileconfig` is a full configuration profile for Claude Code managed settings, found in `examples/mdm` of the anthropics/claude-code repository. It serves local testing and mobile device management (MDM) tools that take a complete profile. The file ships with placeholder `PayloadUUID` and `PayloadOrganization` values, which the README says to replace with the deployer's own. A UUID can be generated with:

```bash
uuidgen
```

This template is community-maintained and may be unsupported or incorrect.